# Design note: embedding Claude Code in a platform that owns provider routing

Some platforms embed Claude Code and decide on its behalf which model provider receives requests. Such a host sets the environment variable `CLAUDE_CODE_PROVIDER_MANAGED_BY_HOST`, and Claude Code changes its behavior in four areas.

**Routing and credentials.** Provider-selection, endpoint and authentication variables found in settings files are ignored. Examples are `CLAUDE_CODE_USE_BEDROCK`, `ANTHROPIC_BASE_URL` and `ANTHROPIC_API_KEY`. A user's settings therefore can't redirect traffic away from the route the host chose.

**Model choice.** Model-selection keys in managed settings, such as `model`, `fallbackModel` and `modelOverrides`, are disregarded no matter which managed source delivers them. The same holds for model-selection variables in a managed `env` block, such as `ANTHROPIC_MODEL` and the `ANTHROPIC_DEFAULT_*_MODEL` family. The purpose is to let the host's model configuration beat a managed model pin that has gone out of date. One control survives: an `availableModels` allowlist in managed settings stays in force unless the host supplies its own.

**Telemetry.** On third-party providers such as Amazon Bedrock, Claude Platform on AWS, Google Cloud's Agent Platform and Microsoft Foundry, Claude Code ordinarily applies an automatic telemetry opt-out. Under a host-managed provider it skips that step, and telemetry follows the standard `DISABLE_TELEMETRY` opt-out.

**Proxy name resolution.** `CLAUDE_CODE_PROXY_RESOLVES_HOSTS=1` is an opt-in that allows the proxy, instead of the caller, to perform DNS resolution. A host that sets `CLAUDE_CODE_PROVIDER_MANAGED_BY_HOST` and wants this behavior has to place `CLAUDE_CODE_PROXY_RESOLVES_HOSTS` in the environment of the process that starts Claude Code.